**Rejected requests while the organization has headroom**

Kwame builds a tool that asks many questions about the same large manual, so most of each request's input comes from the cache. After an administrator capped his workspace, requests started getting rejected, even though the company as a whole was nowhere near its limit.

The likely cause is the limiter type chosen in Set Workspace Rate Limits, an endpoint in the Claude API's beta organization API. Cache reads count toward a workspace `input_tokens_per_minute` limit, so it can reject requests that read mostly from the cache while the organization's limit still has room. The administrator can clear that override and use the type that excludes cache reads, with a POST to `/v1/organizations/workspaces/{workspace_id}/rate_limits/{rate_limit_id}`:

```json
{"limits": [
  {"type": "input_tokens_per_minute", "value": null},
  {"type": "input_tokens_per_minute_cache_aware", "value": 60000}
]}
```

The switch takes effect within about an hour.